Fewer production incidents, less accumulated technical debt, quicker debugging when something goes wrong, and codebases that are easier to maintain are the four outcomes promised to teams that let AI agents carry out whole development tasks. The reasoning is that agents act as "quality gatekeepers," holding standards steady whether or not a deadline is pressing and whatever the developer's level of experience. These are Anthropic's own claims, made in its claude.com article on the key benefits of transitioning to agentic coding with tools like Claude Code.